**Choosing the arm in the `run_team` smoke test**

`run_team` takes a keyword that selects which arm the smoke test exercises in the Python Claude Cookbook notebook "Multi-agent teams under latency pressure and budgets" (September 18, 2026). As written, the test passes `latency_pressure=True`, which shows the team clock and adds a time-matters sentence to the prompts. Swapping in the commented line passes `latency_budget_seconds=60`, which shows the clock with a 60-second budget and adds no sentence. Passing both keywords raises a `ValueError`.

```python
result = await run_team(QUESTION, latency_pressure=True)
# result = await run_team(QUESTION, latency_budget_seconds=60) # the budget arm instead
```